`roots/list`, whose schema type is `ListRootsRequest`, is a Model Context Protocol (MCP) request that travels from the server to the client and asks for a list of root URIs. Roots allow servers to ask for specific directories or files to operate on, and a common example is a set of repositories or directories. The request is deprecated as of protocol version 2026-07-28.